**Reading a response property that the Anthropic Go SDK doesn't define**

*So I can see a property in the Claude API's HTTP response, but the Go struct has nothing for it. I guess my SDK version hasn't caught up. Can I get at it anyway?*

Yes. Response structs in the Anthropic Go SDK have a metadata field called `JSON`, and it includes `ExtraFields`, a `map[string]respjson.Field`. Any property that arrives in the response without a matching struct field is stored in that map. Look it up by its JSON key and call `.Raw()` to get the raw JSON value:

```go
body := res.JSON.ExtraFields["my_unexpected_field"].Raw()
```

In that line, `res` is your response struct and `my_unexpected_field` stands in for the key you want. The map is handy for API features that the SDK doesn't include yet.